**Q: The token script is on every laptop. Where do I register it so the header is present when developers sign in to the Claude apps gateway?**

Add the `customHeadersHelper` key to every place where you set the gateway URL: each managed settings file, macOS profile, or registry policy. In `managed-settings.json` it sits next to the login keys:

```json
{
  "forceLoginMethod": "gateway",
  "forceLoginGatewayUrl": "https://claude-gateway.internal.example.com",
  "parentSettingsBehavior": "merge",
  "customHeadersHelper": "/usr/local/bin/gateway-headers.sh"
}
```

The value is the path of the executable script that prints the extra header as JSON. With the key in those sources, Claude Code sends the header at sign-in to the proxy in front of your Claude apps gateway. Developer machines need Claude Code v2.1.341 or later.